A single Code session that fails to start in Claude Desktop on third-party (3P) on a Mac can mean that security software blocked a copy of the agent helper, the signed binary behind chats, tasks, and Code sessions. After such a block, the app falls back to the helper in the regular `claude-code` folder until it is restarted. Should the block remain when the app next checks the copy, it goes 90 days without using any copy, and allowing the folder during those days doesn't shorten the period. The folder involved is `claude-code-fixed`.